On Google Cloud Vertex AI and Claude in Amazon Bedrock (`bedrock-mantle`), defining a tool inside a message (beta `inline-tools-2026-09-15`) is not documented, but changing tools by reference is. By-reference changes also cover the four platforms where inline definitions are documented: Microsoft Foundry, Claude Models on Google Cloud (Anthropic managed), Claude Platform on AWS and the Claude API. The beta with this broader reach is `mid-conversation-tool-changes-2026-07-01`.